An advisor model, in the Claude Platform's advisor strategy, is the stronger model that an executor model consults while running an agent loop. All that it can pass along is capability that the executor lacks. The size of that capability gap changes when new models ship, and so does the price ratio between the two, so recheck the pairing at every model release.